An analyst at a planetarium compares the entity names that Claude extracted with her hand-made list, and her exact-match script marks "the Moon" wrong because the list says "Moon".

The Claude Cookbook guide "Knowledge graph construction with Claude" handles this by normalizing every name before scoring. In its Python code, `norm` lowercases and strips a name, then looks it up in `ALIASES`, a dictionary from variant spellings to gold names, and keeps the lowercased name when no alias exists. `prf` takes two sets of normalized names and returns precision (the share of predicted names that are correct), recall (the share of gold names found) and F1, which combines the two. Each value is 0.0 when its denominator is empty or zero.

```python
def norm(name: str) -> str:
    lower = name.lower().strip()
    return ALIASES.get(lower, lower)

def prf(predicted: set, gold: set) -> tuple[float, float, float]:
    tp = len(predicted & gold)
    p = tp / len(predicted) if predicted else 0.0
    r = tp / len(gold) if gold else 0.0
    f1 = 2 * p * r / (p + r) if (p + r) else 0.0
    return p, r, f1
```